**Q: If lead-finder finds no reason a company would buy right now, I'm guessing the company can still stay on my list?**

It can. The lead-finder skill in Anthropic's Small Business plugin holds that "A row with no signal is fine. A row with a fictional one is not." Each prospect's "Why now" field, which gives the reason to call, has two acceptable forms. One is a specific, sourced event:

```
Why now: Filed a permit for a 7th building on Mar 14 (county records)
```

The other is an honest statement that nothing turned up and the contact would be a cold approach to a well-matched company:

```
Why now: No specific trigger found — strong fit, cold approach
```

The skill tells Claude to use one of these and never to fill the field with a guess.